**Organization ID for the key policy** is a value displayed in the dialog box used to add an AWS KMS key for customer-managed encryption keys (CMEK), on both Claude Platform and Claude Enterprise. Before pasting the key ARN and clicking **Add**, confirm that the key policy in AWS contains this ID. It belongs in the policy's condition, in place of `<ORGANIZATION_UUID>`:

```json
"Condition": {
  "StringEquals": {
    "kms:EncryptionContext:anthropic:org_uuid": ["<ORGANIZATION_UUID>"]
  }
}
```